**Writing a runbook for our Bedrock ZDR rollout. How do I read the retention mode that's in place today?**

On the `bedrock-runtime` endpoint of Amazon Bedrock, this AWS CLI command prints it:

```bash
aws bedrock get-account-data-retention --region us-east-1
```

Put it in the runbook ahead of the change to `none`, the mode that you set when offering zero data retention (ZDR) to end customers and that makes Amazon Bedrock block any model that would store requests or responses. Record the value, because you might need to set it again: if a later test request returns a `ValidationException` about the retention mode, you go back to the earlier mode and contact your Anthropic account team. The mode step is repeated in every AWS region you use, and only in accounts that have ZDR.